**Q: I gave contractors `allow: [Read, Grep]` in our Claude apps gateway policy. That locks them out of every other tool, right?**

No. `allow` only auto-approves the listed tools and doesn't block the rest. To restrict a tool, add a `deny` rule such as `deny: ["WebFetch"]`.

Managed policies sit under `managed.policies` in `gateway.yaml`. Each has a `match`, either on identity provider groups or `{}` for the catch-all, and a `cli` block with keys such as `availableModels`, `permissions` and `env`:

```yaml
managed:
  policies:
    - match: { groups: [contractors] }
      cli:
        availableModels: [claude-haiku-4-5]
        permissions: { allow: [Read, Grep] }
    - match: {}
      cli:
        permissions:
          allow: [Read, Grep, Edit]
          deny: ["WebFetch"]
        env: { HTTP_PROXY: http://proxy.example.com:8080 }
```

In the contractors policy, `Read` and `Grep` are auto-approved, and that `allow` list restricts nothing else.